A ticketing company's engineer must write the style rules for an agent on Claude Fable 5 that reworks seat-map code while the manager is away. The manager reads only the last message, and lately it has been full of labels the agent invented.

The recommended addendum lets shorthand stand between tool calls and treats the final summary as a re-grounding for someone who saw none of the work. The outcome comes first, followed by the one or two things needed from the user, each explained as if new. Its closing paragraph covers the wording:

```text
When you write the summary at the end, drop the working shorthand. Write complete sentences. Spell out terms. Don't use arrow chains, hyphen-stacked compounds, or labels you made up earlier. When you mention files, commits, flags, or other identifiers, give each one its own plain-language clause. Open with the outcome: one sentence on what happened or what you found. Then the supporting detail. If you have to choose between short and clear, choose clear.
```